**The `claude_code` preset and the git snapshot in the Agent SDK**

The `claude_code` preset, used without a custom `agent`, is how an Agent SDK session keeps Claude Code's git status snapshot outside bare mode. That snapshot lists the current and main branches, the git `user.name`, `git status` output, and recent commits. Three other setups start without it, even when `includeGitInstructions` is `true`: a custom system prompt, a custom main-thread agent, and no system prompt at all, in which case the SDK uses its minimal default.